**When does a Claude MCP connector need an OAuth client that we register ourselves, and what goes in it?**

You need your own client when the authorization server (your identity provider) supports neither of two alternatives: dynamic client registration, or Claude's OAuth client, which uses a Client ID Metadata Document.

In that case, register a client with the authorization server, set its callback URL to the value below, and record the client ID.

```
https://claude.ai/api/mcp/auth_callback
```

One extra condition applies to MCP tunnels in Claude Enterprise. If you use Tunnel OAuth configuration, the connector setting that holds the OAuth URLs, the client must come from dynamic client registration or be your own OAuth client.